**Substance over wording when grading RAG answers**

A numbered list passed against a reference written as one sentence, and an answer with added examples passed because the additions contradicted nothing. An answer about JSON output through tool use failed, since it left out critical points such as providing a single tool and setting `tool_choice`. These verdicts came from Claude 3.5 Sonnet, the LLM judge in the recorded end-to-end evaluation of the Claude Cookbook guide "Retrieval augmented generation" (RAG), published July 2, 2024. That judge looked for the reference's key content, not matching phrasing.